**Why the Claude Cookbooks latency notebook ranks 32 of 36 settings**

Only 32 of the 36 settings in `race.jsonl` are ranked by the Claude Cookbooks latency optimization notebook. That file is the final run behind the notebook's "Putting it all together" section. The notebook has a 95% bar, and one shortlisted model setting did not reach it on the baseline loop, so the notebook omits it. The omitted model setting is Haiku 5.5 at `low` effort.